`/scrape` is the command for using Zyte Web Data, the web scraping plugin for Claude Code. It is followed by a URL and then a description of what to extract. The plugin's marketplace listing gives this example:

```
/scrape https://books.toscrape.com extract book titles, prices, and ratings
```

Here the URL is `https://books.toscrape.com`, and the rest of the line is the plain-English description naming three kinds of data: titles, prices and ratings.